An online coding school has excellent spending data for its Claude-powered exercise hints: tokens and dollars by model, by day. The lead developer sees a large uncached input figure and wants to start cutting without opening the repository.

The data comes from the Usage and Cost Analytics API, through `GET /v1/organizations/analytics/usage` and `GET /v1/organizations/analytics/cost`. Those reports are the preferred way to measure spend, yet no usage report can show structural facts about how requests are built. A high `uncached_input_tokens` total does not say whether a timestamp sits in the system prompt, a course manual is inlined into every request, all tools are sent every time, or tool results accumulate across turns.

A Claude API cost profile therefore reads the request-building code even when the reports are in hand. The reports size the spend, and the code shows which parts of a request produce it.